Before anything ships to the VM behind a travel-booking assistant, the platform lead asks a standard set of questions about each container: does it run as root, can it write to its filesystem, and could the image change unnoticed?

The reference Docker Compose file for MCP tunnels on Claude Platform (research preview) answers each one. Tunnel stack images are pinned by SHA-256 digest, and the `setup`, `cloudflared` and `mcp-proxy` services all carry the same hardening settings:

```yaml
image: cloudflare/cloudflared@sha256:0e56c13c7058fcef9c4f0e7d83372f82330548dbf8f8b366f3d8b506526d93b2
user: "65532:65532"
read_only: true
security_opt:
  - no-new-privileges:true
cap_drop:
  - ALL
```

The `user` line makes the container non-root, `read_only` makes its filesystem read-only, `cap_drop` removes all Linux capabilities, and `no-new-privileges:true` disables privilege escalation. The file remains a reference approach, and the team is responsible for adapting it to their organization's security requirements.